A team might want Claude Code to ask for confirmation before a command touches production config, or to display CI/CD pipeline status next to the conversation and refresh that pane as builds pass or fail. Anthropic names both as things a team can build with mods, the TypeScript functions introduced on October 1, 2026. Its third example is audit logging, which depends on load order: the logging mod loads first, and from that position it can record each call made by all the other mods.